A strict parser that rejects anything unexpected is a poor fit for Safety Case files, Anthropic's investigation requests in Enterprise Frontier Safeguards (beta). If your triage code knows only the risk types `cyber` and `bio`, a case can still arrive with another value in `policy_categories`, and it should go to your default queue. Closing reasons in `status.reason.type` can gain new values as well. New fields are possible too, with a later version of the format, which the file states in `schema_version`.